**Q: What is Doppel? I saw the name on Claude Marketplace.**

Doppel is a social engineering defense platform powered by Claude, and it has a listing on Claude Marketplace. That listing calls it "the agentic platform for Social Engineering Defense" and says it protects three kinds of targets: people, AI agents, and brands. The threats it names are multi-channel phishing, impersonation, and fraud, where multi-channel means the attacks arrive through more than one channel. Doppel's stated aim, in the same listing, is to stop phishing against an organization's people and AI agents before it becomes a breach.